A machine learning engineer at a media company uses Claude on Google Cloud in the Anthropic managed setup. She signs in with the gcloud tool every day and wants to check which batch jobs her workspace has, but she is unsure where the project and workspace belong in the request.

For List Message Batches on Google Cloud (Anthropic managed), both identifiers go in the URL path on `claude.googleapis.com`, with the location set to `global`. Authentication uses a bearer token printed by gcloud:

```bash
curl https://claude.googleapis.com/v1/projects/$ANTHROPIC_GOOGLE_CLOUD_PROJECT/locations/global/workspaces/$ANTHROPIC_GOOGLE_CLOUD_WORKSPACE_ID/invoke/v1/messages/batches \
    -H 'anthropic-version: 2026-10-21' \
    -H "Authorization: Bearer $(gcloud auth application-default print-access-token)"
```

The familiar `/v1/messages/batches` path follows the `/invoke` segment. She sets `ANTHROPIC_GOOGLE_CLOUD_PROJECT` and `ANTHROPIC_GOOGLE_CLOUD_WORKSPACE_ID` before running the command.